**I'm setting up desk phones, numbers and common areas for a bunch of Zoom sub accounts. Can one classic scope handle that, or do I need several?**

The `phone:master` scope is associated with APIs in each of those areas, according to the classic OAuth scopes reference in the Zoom plugin for Claude (anthropics/knowledge-work-plugins). For numbers, it covers listing, updating and assigning phone numbers, plus "Add BYOC phone numbers", "Add peering phone numbers", "List BYOC SIP trunks" and "List ported numbers". Hardware calls include "Update a device", "Delete a device", "Reboot a desk phone" and "List firmware update rules". Common areas get "Generate activation codes for common areas", and "Add a Zoom Room to a Zoom Phone" is included as well. The scope's stated purpose is to view and manage all sub accounts' Zoom Phone information.